**Blocking or prompting on a tool's input parameter in Claude Code**

Background Bash calls, Agent calls that ask for a git worktree, and Agent calls that ask for the Opus model tier can each be blocked or put behind a permission prompt in Claude Code. The matching rules are `Bash(run_in_background:true)`, `Agent(isolation:worktree)`, and `Agent(model:opus)`, written as deny or ask rules. A single parameter value says too little about a call's overall safety, so allow rules stay with each tool's specifier syntax. The pattern behind these examples is `Tool(param:value)`.